Withdrawing consent for future use is possible at any time and specimens are destroyed on request, but the data produced from them beforehand may be kept. While samples remain stored, the protocol says for how long (up to 15 years and indefinitely are the sample wordings) and where (a biorepository or the sponsor's facility). Re-contact about further studies depends on consent, and contact details are held apart from the samples. Anthropic's clinical-trial-protocol skill sets these rules in Section 10.4, Future Use of Stored Specimens and Data.